**Briefing: the Speak AI plugin**

Speak AI is a plugin listed in the Claude plugin marketplace on claude.com, at the address https://claude.com/marketplace/plugins/speakai. The company credited as its maker is also called Speak AI, so the plugin and its developer share a name.

The listing describes the plugin in a single sentence: "Search transcripts, summarize meetings, extract quotes, create clips, and manage Speak AI media through MCP." MCP stands for Model Context Protocol, and it is the channel through which the plugin carries out these tasks.

That sentence breaks down into five capabilities:

1. **Transcript search.** A user can search through transcripts.
2. **Meeting summaries.** The plugin can summarize meetings.
3. **Quote extraction.** It can pull quotes out.
4. **Clip creation.** It can create clips.
5. **Media management.** It can manage Speak AI media.

Besides the description, the marketplace entry credits the developer with the line "Made by Speak AI". It offers a "View source" link under the label "Plugin source", and it displays an install count, which stood at 93 when the listing was recorded.